Priya, a site reliability engineer, wants to check her team's agent sessions from a terminal. She holds AWS credentials and is unsure how to prove her identity to the Bedrock host with nothing but curl.

The curl request for List Sessions, in the Managed Agents beta on Amazon Bedrock, authenticates with AWS Signature Version 4 (SigV4), which signs the request with AWS credentials. Two curl options do this:

```bash
--aws-sigv4 "aws:amz:$AWS_REGION:bedrock" \
--user "$AWS_ACCESS_KEY_ID:$AWS_SECRET_ACCESS_KEY"
```

The `--aws-sigv4` string carries the region and ends with the signing service name, `bedrock`. The `--user` option joins the access key ID and the secret access key with a colon. Priya uses the same `$AWS_REGION` in the signing string as in the hostname `bedrock.$AWS_REGION.amazonaws.com`. The full request also sends her session token in the `x-amz-security-token` header.